**Keeping plugins updated with the main auto-updater off**

A user may disable the main Claude Code auto-updater and still want installed plugins to keep updating on their own. Claude Code 2.1.2 made that combination possible on January 9, 2026, by letting plugin autoupdate run despite the disabled updater. The environment variable introduced for this purpose is named `FORCE_AUTOUPDATE_PLUGINS`.

```
FORCE_AUTOUPDATE_PLUGINS
```